**Q: My manager asked for the exact system prompt we tested several rounds ago in our Claude eval loop. Is there a quick way to get it?**

Open that round's `vN/` directory. In eval hill-climbing, the loop of editing a Claude app and re-scoring it on a fixed eval, each applied change is followed by a snapshot of the complete edited artifact. That might be the system prompt, a skill file (stored as `vN/skill.md`, for example) or whatever else is being tuned.

The snapshot exists so that a round can be inspected by itself. `vN/change.patch` shows only what that round altered, so with patches alone you would have to replay the chain of them to rebuild the prompt. With the full copy, you read one file.